**Q: I was under the impression that the early 0.3.x releases of Anthropic's Python SDK were stuck without Pydantic v2 support. True?**

That holds only for releases before 0.3.10. The Anthropic Python SDK (anthropic-sdk-python) added support for Pydantic v2, the second major version of the Pydantic library, in version 0.3.10, released on 2023-08-16. A related client feature came about two months later: version 0.3.14, released on 2023-10-11, added forwards-compatible Pydantic methods. These were separate steps within the 0.3.x line. A project on 0.3.13 (2023-09-11), for instance, had Pydantic v2 support but not yet the forwards-compatible methods, while one on 0.3.9 (2023-08-12) predated both changes.